Before an application for Enterprise Frontier Safeguards (EFS, in beta) can be started from a vendor's link, the company's Claude organization is connected to the applicant's user profile at that vendor. Only then does the applicant open the EFS program, begin the form and, if asked about the application route, choose **From a platform's link**. A company that Anthropic already approved makes the connection and skips the application. In the Verification Portal, Anthropic's site for applying to programs, the button that makes it is **Link profile**.